`add-iam-policy-binding`, a `gcloud projects` command, is how a developer grants `roles/claude.user` to their own Google account for local development with Claude Models on Google Cloud (Anthropic managed):

```bash
gcloud projects add-iam-policy-binding my-project-id \
  --member="user:you@example.com" \
  --role="roles/claude.user"
```

Two placeholders need real values. Swap `my-project-id` for your project ID and `you@example.com` for your Google account's email address. Running the command requires permission to change the project's IAM policy.